A newsroom tool reads material from a Model Context Protocol (MCP) server. Editors want a text draft summarized by Claude right away, and they also want a JSON data file uploaded.

Both items are MCP resources, read by URI with `mcpClient.readResource({ uri })` on a connected MCP client. The Anthropic TypeScript SDK has a beta helper for each destination. `mcpResourceToContent()` places a resource inside a message's `content` array, and `mcpResourceToFile()` prepares one for `anthropic.files.upload()`:

```typescript
import { mcpResourceToContent, mcpResourceToFile } from "@anthropic-ai/sdk/helpers/beta/mcp";

const anthropic = new Anthropic();

const resource = await mcpClient.readResource({ uri: "file:///path/to/doc.txt" });
await anthropic.beta.messages.create({
  model: "claude-opus-5-6",
  max_tokens: 1024,
  messages: [
    {
      role: "user",
      content: [
        mcpResourceToContent(resource),
        { type: "text", text: "Summarize this document" }
      ]
    }
  ]
});

const fileResource = await mcpClient.readResource({ uri: "file:///path/to/data.json" });
await anthropic.files.upload({ file: mcpResourceToFile(fileResource) });
```

The draft goes inline beside the instruction, and the data becomes an uploaded file.